`AnthropicClient` is the type of the variable that holds a Claude API client in the Anthropic Java SDK. It lives in `com.anthropic.client`. Instances come from a second class, `AnthropicOkHttpClient`, in `com.anthropic.client.okhttp`, which offers two routes: the one-call `AnthropicOkHttpClient.fromEnv()` and the chain `AnthropicOkHttpClient.builder()...build()`. Code that creates a client therefore imports both classes.

```java
import com.anthropic.client.AnthropicClient;
import com.anthropic.client.okhttp.AnthropicOkHttpClient;

AnthropicClient client = AnthropicOkHttpClient.fromEnv();
```